**Surely I can skip making an agent and just open a Managed Agents session with a model name?**

That won't work: a Claude Managed Agents session needs an agent that already exists. The agent object carries `model`, `system` and `tools`, so creating it is the required first step. In the PHP SDK:

```php
$agent = $client->beta->agents->create(
    name: 'Coding Assistant',
    model: 'claude-opus-5-6',
    system: 'You are a helpful coding assistant.',
);

$session = $client->beta->sessions->create(
    agent: $agent->id,
    environmentID: $environment->id, // an existing environment
);
```

The two calls appear together here only to show the order. In production, create the agent once during setup, store its ID, and reuse it for each session. Even the `agent_with_overrides` form, which changes settings for one session, builds on an existing agent.